**Q: What does a single finding from vendor-ai-review look like?**

In the playbook comparison of the vendor-ai-review skill (ai-governance-legal plugin, Anthropic's claude-for-legal repository), each contract term gets its name, a severity rating and four fields:

> **[Term name]**
> 🟢 / 🟡 / 🟠 / 🔴
> **Vendor says:** [summary of what the contract actually says]
> **Our position:** [from `~/.claude/plugins/config/claude-for-legal/ai-governance-legal/CLAUDE.md`]
> **Gap:** [specific delta — or "Aligned"]
> **Proposed fix:** [specific redline language, or "escalate — outside fallback"]

"Our position" comes from the team's playbook, which is kept in that CLAUDE.md file. A redline is a marked-up edit to the contract wording, and "fallback" means the acceptable fallback position that the playbook records.